**Support reply: "The beta header does nothing on Claude Opus 4.6"**

*Question received:* "My Claude API request uses `claude-opus-4-6`, `thinking: {"type": "enabled", "budget_tokens": 10000}` and the `interleaved-thinking-2025-05-14` beta header. Why is there no thinking between tool calls?"

*Reply:*

What you are after is interleaved thinking. Claude can think ahead of its first tool call, and interleaving adds thinking between calls, so that it weighs each tool result before deciding what to do next.

There are two routes to it, depending on the thinking mode. Adaptive thinking, where Claude determines when and how much to think, interleaves automatically and needs no header. Manual extended thinking, the legacy mode with `budget_tokens` that you are using, needs the header.

The header route covers four models:

- Claude Sonnet 4.6, on which the header is deprecated
- Claude Opus 4.5, a model that is deprecated on Anthropic-operated platforms
- Claude Sonnet 4.5, which is retired except on Amazon Bedrock (`bedrock-runtime`)
- Claude Haiku 4.5

Claude Opus 4.6 is not among them. It accepts manual extended thinking, but only adaptive thinking interleaves on it. Change the `thinking` value, drop the header, and steer depth with `effort` in place of a token budget:

```json
{
  "thinking": {"type": "adaptive"},
  "output_config": {"effort": "medium"}
}
```

Keep in mind that thinking is off by default on Claude Opus 4.6, so the `thinking` parameter has to be set explicitly. Adaptive mode can also skip thinking when a request does not need it.